A language-school directory inherited a script pinned to `claude-opus-4-5-20251101`, and its infrastructure lives on Google Cloud. The new developer wants half-price background processing for school profiles but suspects it needs a newer model or a different platform.

All active Claude models support the Message Batches API. That covers Claude Fable 5.2, Claude Mythos 5.2 (limited availability), Claude Opus 5.6, Claude Sonnet 5.6 and Claude Haiku 5.5, plus earlier ones such as `claude-haiku-4-5-20251001` and `claude-opus-4-5-20251101`. The pinned model can stay.

The feature is stable on three platforms: the Claude API, Claude Platform on AWS, and Claude Models on Google Cloud (Anthropic managed). The developer should confirm that the directory uses the Anthropic-managed Google Cloud offering, then submit the profile requests as a batch with the existing model ID.